**Does a Claude Haiku 5.5 advisor return readable advice?**

It does not. Claude Haiku 5.5 encrypts what it returns as an advisor in the Claude API's beta advisor tool. Claude Sonnet 5.5 and Sonnet 5.6 behave the same way, as do Claude Opus 5, Opus 5.5 and Opus 5.6, Claude Fable 5, Fable 5.1 and Fable 5.2, and Claude Mythos 5, Mythos 5.1 and Mythos 5.2. With any of them, the `content` of the `advisor_tool_result` block holds an unreadable `encrypted_content` value plus a `stop_reason`. That content type is called `advisor_redacted_result`.